**Q: I was going to script the MCP tunnel install to look up digests from the registry, then run cosign on them. If the signature passes, any problem?**

Yes. Older signed releases pass the signature check too, so a passing result on a digest you found in the registry doesn't show that you have the release you intended. For a Claude Enterprise MCP tunnel, get the chart version and all three digests (chart, `tunnel-gateway` image, `tunnel-client` image) from the MCP tunnel releases page. A digest identifies an exact artifact, and each begins with `sha256:`. Use those same values in the verification command and in the later deployment steps.

The releases page matters for one more value. Should the signing identity change, that page lists the new pattern to pass to cosign's `--certificate-identity-regexp` flag.